Developers running Claude on Amazon Bedrock, through `bedrock-runtime` or `bedrock-mantle`, face two limits when they plan long turns. Work submitted as a batch inference job can neither receive a resumption token nor submit one, which puts the Resumable Messages beta out of reach for those requests. The second limit concerns Message threads, which Bedrock does not offer, and turning Resumable Messages on or off makes no difference to that.